From traditional assessments to more complex real-time scenario analysis: that is the path risk measurement has taken at investment firms over decades of applying technology to it, by Anthropic's account. Anthropic gave this summary in August 2026 as background when it introduced the digital risk analyst it was co-developing with the investment firm Millennium, an AI teammate built with Claude.